The notes column in a developer's test sheet for a résumé-screening helper on the Claude API reads "maybe", "nice", "meh" and "ask Priya". Nobody can build the next round of tests from it.

A measured latency search, the staged method for weighing many speed changes on an eval, uses a fixed vocabulary. Every change measured alone against the baseline, the current setup, receives one of three statuses plus a one-line reason:

- **kept**: it did its job on this workload.
- **can't tell**: quality is within the noise of the bar, or seconds are within the noise.
- **dropped**: it fails the quality bar or the limit on the second wait by more than the noise, or it measurably worsened what it targets.

With each row rewritten this way, the sheet shows which changes move on to the combinations and why.